**I set big_pages=True on call_tool in desk_agent. That's the only place it matters, isn't it?**

No, it has to match in three places. In the desk_agent eval behind the Claude Cookbooks latency cookbook, `big_pages` doubles the page sizes: estimate lines go from 15 to 30, ledger rows from 10 to 20, and catalogue numbers from 20 to 40. It also rewrites three of the tool descriptions. For that reason, give the same value to `tool_specs`, `first_turn` and `call_tool`:

```python
tool_specs(big_pages=True)
first_turn(item, big_pages=True)
call_tool(item, name, args, big_pages=True)
```